During review of a Python app that lets Claude update hiking-trail descriptions, someone notices a symlink inside the trails folder pointing elsewhere on the disk. The handler only checks that a filename starts with the folder's name, then opens it.

With the Claude API text editor tool (`text_editor_20250728`), `path` is untrusted model output. Before executing any command, the handler resolves it to canonical form with the language's built-in path utilities and verifies that it remains inside a fixed project root:

```python
import pathlib

root = pathlib.Path("/srv/trails").resolve()

def confine(path):
    target = (root / path).resolve()
    if not target.is_relative_to(root):
        raise ValueError("path escapes project root")
    return target
```

Only the checked `target` is used; the raw `path` never goes directly to `open()`, `writeFile` or `unlink`. Requests that escape through `..`, symlinks or absolute paths outside the root are rejected. URL-encoded traversal such as `%2e%2e%2f` must be rejected as well, which the handler tests for in addition to the function above.